**Excluding unqualified leads in the Small Business plugin**

Unqualified leads are filtered out by status in Anthropic's Small Business plugin. In Zoho CRM a skill drops `Not Qualified` and `Junk Lead` from `Lead_Status`, in HubSpot it drops `Unqualified` from `hs_lead_status`, and in Salesforce it drops the org's own unqualified values from `Status`. To learn where a lead came from, it reads `Lead_Source` in Zoho CRM, `hs_analytics_source` in HubSpot or `LeadSource` in Salesforce. The creation date sits in `Created_Time`, `createdate` or `CreatedDate`, in that same order. These names come from the field mapping in the plugin's `crm-of-record.md`.